An engineer at a recipe-app company edited a YAML file on her laptop, restarted the tunnel's proxy, and saw nothing change. She suspects that the proxy is looking somewhere else for its settings.

MCP tunnels on Claude Platform, which are in research preview, include a proxy whose configuration source depends on the deployment method:

- With Compose, the proxy reads `/etc/mcp-gateway/config.yaml`.
- With Helm, the proxy reads the rendered ConfigMap, which is populated from the `gateway.config.*` values.

If her deployment uses Compose, the edits need to end up at `/etc/mcp-gateway/config.yaml`, the path the proxy reads. On a Helm deployment she changes the values under `gateway.config.*`, because the ConfigMap is rendered from them. Fields such as `listen_addr`, `routes` and `log_level` belong to the proxy configuration in both cases.